`Anthropic\Beta\Sessions\Events\ManagedAgentsUserToolConfirmationEventParams` is the fully qualified PHP class for tool confirmations in Claude Managed Agents. Its `with()` call receives `result` and `toolUseID` as named arguments. The second is the `id` of the `agent.tool_use` or `agent.mcp_tool_use` event that paused. This form needs PHP SDK 1.0.0+, since earlier versions require a `type:` argument on most `::with()` calls.

```php
use Anthropic\Beta\Sessions\Events\ManagedAgentsUserToolConfirmationEventParams;

$confirmation = ManagedAgentsUserToolConfirmationEventParams::with(
    result: 'deny',
    toolUseID: $event->id,
);
```